# Before and after: smaller changes in Claude Code 2.1.336

Claude Code 2.1.336 shipped on December 3, 2026. The comparison below covers changes to the model picker, Windows Bash handling, artifacts, charts and mods.

| Area | What 2.1.336 did |
|---|---|
| `/model` | Left retired models out of the list, apart from the model currently in use |
| Bash on Windows | Applied the long-command, path-hint and working-folder fixes from 2.1.335 on Team, Enterprise and API keys as well |
| Artifact tool | Added to its list the time you last opened each artifact |
| Bundled dataviz skill | Marked charts built from made-up values as simulated, on the chart itself |
| Mods | Added `$.process.open` and `view.isScrolledBack` |

**Reading the table.** A retired model that vanished from `/model` after an upgrade reflects the new filtering; a session still running on a retired model continues to see that one entry.

Windows users on Team or Enterprise, or with an API key, received the 2.1.335 fixes one version later. Among those fixes is a command split, and `disableWindowsBashCommandSplit` turns it off.

The last-opened time exists so that Claude can answer a request like "bring up the artifact I looked at earlier".

For mod authors, the two additions solve separate problems. `$.process.open` holds a child process that lives for a long time. `view.isScrolledBack` reports when the transcript in fullscreen mode has been scrolled away from the bottom.